**Half our company is on Claude Enterprise and the platform team has a Claude Console org. I'd love to maintain one reporting job, not two. Which endpoints?**

Build on the Usage and Cost Analytics API (beta): `/v1/organizations/analytics/usage` and `/v1/organizations/analytics/cost`. Its endpoints, parameters and response fields are the same for both organization types, which makes it the better base than the legacy Claude Enterprise reports such as `usage_report` and `cost_report`. The credential does differ. Claude Console organizations send a Console Admin API key or another Admin API credential, while Claude Enterprise organizations send a key with the `read:analytics` scope.

On the Claude Enterprise side you also gain usage and cost broken down by claude.ai project and project tag, provided your organization has access to project tags.